A high-priority warning tells the user of the email-agent demo (`anthropics/claude-agent-sdk-demos`) that the one-click urgent-support action found urgent mail, while an empty result produces a normal-priority info notice. In the TypeScript handler these are the option pairs `{ type: "warning", priority: "high" }` and `{ type: "info", priority: "normal" }`, selected by testing `urgentEmails.length > 0`. The pair is passed as the second argument, after the message text, to the `ActionContext` method `context.notify`.